A sales enablement lead named Ingrid maintains her company's written guidance on spotting unhappy customers. A colleague claims an agent would do just as well without such documents, and she wants a small experiment to bring to the argument.

The Account Intelligence breakout in Anthropic's `anthropics/agent-sdk-workshop` repository offers one. The exercise builds a pre-renewal briefing agent on mock data, and its `knowledge` component is what lets the agent check the sales playbooks. Removing `knowledge` takes that ability away. Ingrid can then ask for a briefing on account A-2201 (Pelledryn Data Sciences), which looks great on paper but has a risk signal in its interaction notes. The thing to watch is whether the agent still spots that signal without the playbooks or just reads the usage numbers back. She starts the breakout with `./workshop breakout account-intelligence`.